Committing, pulling, or switching branches between a triage and its patch step means running the triage again. To avoid that, leave the repository as it is until you have asked for fixes to the findings that were judged valid. The way to ask is to accept the offer that appears when the Claude Security plugin's Vulnerability Triage, started in Claude Code with `/claude-security triage`, comes to its end.